Workload Identity Federation, interactive OAuth and auth profiles were added to the `ant` CLI, Anthropic's command-line tool, in version 1.5.0 on 2026-05-04. One day later, on 2026-05-05, version 1.6.0 extended the federation work by allowing a workspace to be targeted for the OIDC (OpenID Connect) federation token exchange.